**An empty `content` array and what to read first**

`content` is an empty array on a Claude API response when a refusal arrives before any output. The status is 200 and no error is raised, so nothing else warns the caller. The relevant fields look like this:

```json
{
  "stop_reason": "refusal",
  "content": []
}
```

Code should test `stop_reason` for `refusal` first and read `content` only afterward.